**Q: I inherited Python Claude Agent SDK code that sets `max_thinking_tokens`. What does it do, and should I keep it?**

It caps Claude's reasoning. Version 0.1.6 of the Python Claude Agent SDK added `max_thinking_tokens` to control the maximum number of tokens allocated to Claude's internal reasoning process, known as extended thinking. The aim was to let developers fine-tune the balance between response quality and token usage.

Whether to keep it depends on your version. Release 0.1.36 deprecated `max_thinking_tokens` and added a `thinking` field to `ClaudeAgentOptions` that takes precedence over it. From 0.1.6 up to 0.1.35 your inherited option predates that change. On 0.1.36 or later, switch to `thinking`, and remember that it wins if both are set.